`main.py` in `merchant-agent/runtime-agent-sdk` is the console for `merchant_agent_sdk`, the Claude Agent SDK runtime of the merchant agent in anthropics/commerce-agents. Started without arguments it opens a chat with the mock store; with `--once` and a message it runs a single turn. The console's output has four parts: the reply, each presentation payload printed as JSON, the tools that were called, and the cost.

```bash
python merchant-agent/runtime-agent-sdk/main.py
python merchant-agent/runtime-agent-sdk/main.py --once "how did last week go"
```